**Claude for Work: who controls a member's account**

Claude for Work is the name for an organization's Claude plan at the Team or Enterprise level. Anthropic classes it as a commercial product, in the same group as the Anthropic API. The consumer products are a different group: Claude Free, Pro and Max, along with Claude Code when it is used from an account on one of those three plans. Privacy information for the consumer group is published separately, so a person on a Team or Enterprise plan should rely on the commercial information instead.

Within a Claude for Work organization, one role sits at the center of account control. The organization designates a Primary Owner, and that person manages each member's Work account together with all of the data tied to it. Two specific powers come with the role.

The first concerns data. A Primary Owner can request access to a member's user data by way of a data export. Such an export may contain the conversations the member has had with Claude, the files the member uploaded, and the member's usage patterns.

The second concerns membership. If it becomes necessary, a Primary Owner can remove a member's access to the Claude for Work plan account.

None of this is meant to be hidden from members. Information about who can access and control the data in a Work account is shared with each member at the time the Claude for Work plan account is set up.